**How to check your setup after Claude Cowork and chat merge**

Claude's new experience combines Claude Cowork and chat into one conversation with no mode to pick. It is rolling out in stages on Pro, Max, and Ultra plans on web, desktop, and mobile, and it reaches Team and Enterprise plans where Chat and Cowork unified is turned on. Several Cowork items have moved, and these steps show where to find them.

1. **Review your standing instructions.** Cowork's Global instructions setting has been folded into Instructions for Claude, the preferences that apply to every conversation. Open Settings > Your Claude, or Settings > Account if you see the older Settings layout. Read what is there and confirm that it says what you want.

2. **Locate your folders in Claude Desktop.** The folder where Cowork saved its work has not gone away. In Settings it is labeled Storage folder. The folders you granted Cowork access to are a separate list, shown under Trusted folders.

3. **Find older Cowork tasks by browsing.** Search will not return them, because it covers only your chats and new conversations. Look for an older task by its name in Recents, the single list that holds chats and tasks together. If you have the new look, you can find these tasks in Library.

4. **Note which tasks ran only on your computer.** The memory from those local Cowork tasks stays with the tasks themselves. If you need that context, go back to the task it belongs to. Existing Cowork tasks open as they did before, so you can continue them. On Enterprise plans, tasks that ran on your computer need Cowork on for your role and your organization, and they open read-only if an admin turns it off for either.